"Choose what to expose" is the title of a three-lesson part of "Build an MCP server", a Claude Academy course. It starts with "Choose between MCP tools, resources, and prompts". Two hands-on lessons follow: "Add a resource to your MCP server" and then "Add a prompt to your MCP server". The part sits between "Write tool descriptions and error messages" and "Serve it to other people" in the course outline.